`description`, `rubric` and `max_iterations` are the fields that a `user.define_outcome` event carries in this Claude Managed Agents (beta) example. `description` states the deliverable. `rubric` has `type: "text"` and holds the rubric text as a string in `content`. `max_iterations` is optional. The TypeScript SDK sends the event through `client.beta.sessions.events.send()`, as the kickoff in place of a `user.message`.

```typescript
const STARTER_RUBRIC = `# Report rubric - starter, tune the criteria
- Output is a single \`report.md\` in /mnt/session/outputs/
- Every claim cites a source URL
`;

await client.beta.sessions.events.send(session.id, {
  events: [
    {
      type: "user.define_outcome",
      description: "Write a competitor-pricing report as report.md",
      rubric: { type: "text", content: STARTER_RUBRIC },
      max_iterations: 5,
    },
  ],
});
```